# Security reviewer's notes on an MCP tunnel deployment in Claude Enterprise

These notes list what a reviewer asks about secrets and signers before approving a Kubernetes deployment of the MCP tunnel stack.

**What can each token do if it leaks?** A tunnel client that connects with the *connect token* can receive any request for the tunnel. The holder of a *setup token* can add a certificate authority (CA) to the tunnel or revoke one. claude.ai displays each token a single time, and the approved path from Owner to engineer is the organization's secrets manager.

**Where is the CA key?** The proxy, `mcp-proxy`, needs a server certificate from a CA that the tunnel trusts.

- Under the setup token option, the stack's setup component generates the CA and the certificate and registers the CA through the tunnel certificate API, a beta API. The key lives in the deployment. This option is the fallback when neither own-certificate option fits, and the engineer has to ask the Owner for the token.
- Under **Your own CA**, the key is in the deployment as well.
- Under **Your own server certificate**, it is not. The team creates a dedicated CA and takes on issuing and renewing the certificate. Installs through `kubectl apply` or Kustomize have no other choice.

**Whose signature is accepted on the release?** The cosign checks on the chart and images should carry these two flags unchanged:

```bash
--certificate-identity-regexp '^https://github\.com/anthropics/(mcp-gateway|tunnel)/\.github/workflows/publish\.yml@refs/heads/main$'
--certificate-oidc-issuer https://token.actions.githubusercontent.com
```

The pattern matches the `publish.yml` workflow on `main` in the `mcp-gateway` or `tunnel` repository under `anthropics`. If a different pattern turns up in review, compare it with the MCP tunnel releases page, which publishes the new value when the signing identity changes.